A regional sales manager has just linked her company's employee-knowledge system to Claude. She is unsure which work areas she connected, what she is allowed to see, and how to look up a team that colleagues keep mentioning.

The system is Ontora, and its Claude connector has tools for organization and account information. On the account side, it lists `get_profile`, `get_my_permissions` and `list_connected_workspaces`. These matter because a user selects the workspaces to connect when signing in with an Ontora account, and access follows the user's workspace membership and permissions. On the organization side, the Ontora connector lists `get_organization_entity` and `resolve_organization_names`. Ontora's marketplace listing says that users can find relevant people, teams and processes through Claude and explore how they relate, which covers the sales manager's question about that team.